Customer-owned storage events, together with encryption key events, give a platform offering Enterprise Frontier Safeguards (EFS) another way to learn that a customer's bucket or key has failed. Both subscriptions are offered on Claude Platform and come in addition to the email that Anthropic usually sends to the platform's organization. Recovery has no special path for a platform's customers: it works as it does for any failed key or failed bucket.